Ben's Windows fleet at an architecture firm gets Claude Code policy twice: a device-management policy in the HKLM registry and a `managed-settings.json` file under `C:\Program Files\ClaudeCode`. He put the sign-in restrictions in the file, saw them ignored, and then turned on merging in the hope that both sources would count:

```json
{
  "managedSourcesBehavior": "merge"
}
```

Merging doesn't help here. MDM or OS-level policies rank above managed settings files, and when Claude Code would select the MDM policy over the file, it ignores login keys in the file, even under `managedSourcesBehavior: "merge"`.

On a machine with both sources, login keys belong in the MDM policy. Ben moves `forceLoginOrgUUID` and `forceLoginMethod` from the file into the HKLM policy. The same placement applies to the gateway login keys and `allowedAdminConsoleOrgUUIDs`, and on macOS the MDM policy is the plist.